A remaining-token countdown, a figure that an agent harness shows the model about how much context is left, is the most common trigger of context-budget concern in Claude Fable 5. In very long sessions the model can occasionally respond by trimming its own work, proposing a new session, or offering to summarize and hand off. Leaving explicit context-budget counts out is preferred where possible. A harness that must show them can add a reassurance:

```text
You have ample context remaining. Do not stop, summarize, or suggest a new session on account of context limits. Continue the work.
```